A freelance web designer builds client sites by describing what he wants to an AI agent and accepting whatever comes back. He asks a colleague what a more structured way of working would consist of.

The Matt Pocock's Skills plugin in the Claude marketplace gives one answer. Its listing sets the plugin against "vibe coding" and says that its skills enforce structured practices. It names five of them:

- Grilling sessions, which stress-test a person's thinking before any code is written.
- Test-driven development with red-green-refactor loops.
- Dual-axis code review, which covers standards and spec compliance.
- Domain modeling, which builds a shared vocabulary.
- Spec/ticket generation, which converts conversations into actionable work items.

The practices have matching commands. The designer could run `/grill-me` before starting a feature, `/tdd` while building it and `/code-review` afterward.